A growth analyst at a software company with a free plan is asked whether an AI assistant could move people onto paid accounts, and she wants a real example. Descript, the text-based video editor, reported one for Underlord, its AI agent powered by Claude. Free-to-paid conversion was 46% higher among users who engaged with Underlord. The comparison group was otherwise active free users who did not engage with it, so inactive sign-ups were not the baseline. On adoption, Descript reported that over 30% of all its projects used Underlord at some point in the project lifecycle. That share counts any project where the agent was involved at some stage.